Mei is a freelance developer who signed in to a client's organization from Claude Code in VS Code. The engagement is over, and every project on her laptop still uses the client's provider and settings. She considers reinstalling.

Signing in again is enough. The client manages Claude Code from the Enterprise Admin Console, and its settings apply only while she is signed in to that organization. To get her own account back, Mei runs this command and selects her own account:

```text
claude auth login
```

If she wants to sign out of everything, she runs this instead:

```text
claude auth logout
```

Developers who use VS Code run these commands in a terminal, so Mei opens one to do it.